**How far behind was Vertex AI in getting Claude's 1M token context window?**

Two weeks. The 1M token context window first launched in beta for Claude Sonnet 4 on August 12, 2025, and at that point it covered the Claude API and Amazon Bedrock. Vertex AI received it on August 26, 2025. So a team building on Vertex AI between those two dates did not yet have the larger window, while teams on the other two platforms could already try the beta. August 26 was also the day Anthropic increased rate limits on that window for Claude Sonnet 4 on the Claude API.